The growth-pulse skill's output template, in Anthropic's Small Business plugin, tells Claude: "Do not manufacture drama." A calm month is supposed to read calm. Its sample for a steady period opens with "Nothing moved much" and lists "Nothing urgent this week" as the action. The reason given is that "A pulse that invents three urgent actions every week trains the owner to stop reading it."